An astrology app has an "ask anything" box, and its operator sees two sorts of trouble. A few questions are plain threats that must be stopped at once. Other accounts send a steady trickle of questionable text, where no single message justifies a ban.

A yes-or-no filter treats those cases alike. With Claude, the moderation prompt can instead define several risk levels, such as 0 for no risk, 1 for low, 2 for medium and 3 for high, and ask for one in a JSON field named `"risk_level"`. The app then attaches a different action to each level, which is how it sets the aggressiveness of its moderation. One workable policy blocks high-risk queries automatically and flags users who accumulate many medium-risk queries for human review. Claude supplies the level for each message, and the app's own code applies the policy.